**How to inspect PlanetScale databases from Claude Code**

This guide uses the PlanetScale plugin from the Claude marketplace. Once the plugin is installed, Claude reaches PlanetScale resources through natural language, so each step below is a plain request. The quoted prompts are examples from the plugin's listing.

**Step 1: Install the plugin.** It provides a hosted MCP (Model Context Protocol) server that is authenticated. The server is the direct link between Claude and your PlanetScale organizations, databases, branches, schema and Insights data.

**Step 2: See what exists.** Start at the organization level:

> "List all databases in my PlanetScale organization"

**Step 3: Look at a table's structure.** Name both the table and the branch:

> "Show the schema for the users table on the main branch"

**Step 4: Check performance.** The plugin surfaces slow queries through PlanetScale Insights:

> "Find the slowest queries hitting my production database"

**Step 5: Go further as needed.** The same connection lets you run queries against your data and get organizational and account information. Browsing organizations and branches works from the same place.

Every one of these steps happens inside Claude Code. The three sample prompts move from the broadest view, a whole organization, to a single table, and then to the queries running on a production database.